Hye-jin is a freelance developer staring at an empty file. Her client wants a Python MCP (Model Context Protocol) server, and her first question is simply what belongs at the top before any tool code gets written.

The Quick Reference in the Python MCP Server Implementation Guide, part of the mcp-builder skill in Anthropic's anthropics/skills repository, lists five key import lines:

```python
from mcp.server.fastmcp import FastMCP
from pydantic import BaseModel, Field, field_validator, ConfigDict
from typing import Optional, List, Dict, Any
from enum import Enum
import httpx
```

The first line brings in FastMCP, the MCP Python SDK's high-level framework for building servers. The Pydantic names are the ones used to define and validate tool input models. The `typing` line supplies `Optional`, `List`, `Dict` and `Any` for type hints, and the last two lines import `Enum` and `httpx`.